**Q: I copied the event names from my SSE stream code into my Managed Agents webhook handler, and my `session.status_idle` branch never runs. What's going on?**

The two channels use separate namespaces. SSE (server-sent events) streams have types such as `session.status_idle` and `span.outcome_evaluation_end`. Webhooks, the HTTPS POSTs that Anthropic sends to your endpoint, carry their own values in `data.type`, such as `session.status_idled` and `session.outcome_evaluation_ended`. The names look alike, which makes the mismatch easy to miss.

Keep separate constants for webhooks. In the Python SDK, where `event` is the value returned by `client.beta.webhooks.unwrap()` and `notify_user` is your own function:

```python
data = event.data
match data.type:
    case "session.status_idled":  # webhook name, not the SSE name
        session = client.beta.sessions.retrieve(data.session_id)
        notify_user(session)
```